Monday is the first day for an advisor joining a growing firm, and she has a client meeting on her calendar that week. Her supervisor remembers past hires spending their early weeks just getting the firm's systems working together before they could prepare for anyone.

The Advisor onboarding skill in Anthropic's Claude for Financial Advisors plugin targets that gap. The plugin bundles advisor skills and connectors in one install; connectors give Claude access to the firm's systems, and each skill supports a specific moment in an advisor's day.

Advisor onboarding does two things: it connects the firm's tools, and it runs the first meeting prep automatically. Anthropic says this helps a new advisor be productive on day one instead of week three. For the new hire, her first meeting prep comes as part of getting set up.